Members of a Claude Enterprise organization who would otherwise copy wiki text into a chat, or upload a document from their drive, can have Claude reach the application where that material lives. Claude then works from live context drawn from the drive, wiki or ticket tracker itself. The feature that provides this access is called a connector, and the open standard underneath it is MCP.